Two retired Claude Sonnet versions pair 200K tokens of context and 64K tokens of max output with a base rate of $3 per million input tokens and $15 per million output tokens. Which one a developer can still reach depends on the cloud platform. On Claude Models on Google Cloud (Google managed), the version excepted from retirement is Claude Sonnet 4. On Amazon Bedrock (bedrock-runtime), the excepted version is Claude Sonnet 4.5.